**Q: What does `sub` look like in a Claude Tag token? I need to parse it safely.**

In the identity token that Claude Tag uses for Federated agent access, the `sub` (subject) claim names one agent in one organization:

```text
wimse://identity.anthropic.com/org/<your organization ID>/agent/<agent ID>
```

The `wimse://` form follows the IETF WIMSE working group's workload identifier specification. The organization ID starts with `org_`, and the agent ID starts with `cagt_`. Both IDs use only letters, digits, `_`, and `-`, so neither can contain `/` or `:`, and those separators in the subject never come from inside an ID. Check the organization part, since one issuer serves every Claude Tag organization.